**`totalFiles` and `totalLines` on `GrepOutput` (TypeScript Agent SDK)**

`totalFiles` and `totalLines` are optional numbers in `GrepOutput`, the result of the `Grep` tool in the TypeScript Agent SDK. Each gives a size before pagination and belongs to one search mode:

| Field | Mode | Meaning | Requires |
| - | - | - | - |
| `totalFiles` | `files_with_matches` | Total number of results before pagination | Claude Code v2.1.208 or later |
| `totalLines` | `content` | Total number of lines before pagination | Claude Code v2.1.210 or later |